**Sampling in the Model Context Protocol**

In the Model Context Protocol (MCP), sampling is the standardized way for a server to obtain output from a language model by asking the client for it. The output is also called a completion or a generation. The server does not contact a model provider, so it needs no API key of its own. The client sits between the server and the model and stays in charge of three things: access to models, the selection of a model, and permissions.

A sampling request is not limited to text. Servers can ask for text, audio or image-based interactions, and they have the option of including context from MCP servers in the prompt.

The feature exists to support agentic behavior. An LLM call can be nested inside another MCP server feature, which means a server that is partway through handling a client's request can ask for a generation and use the answer to finish its work. MCP leaves open how this appears to the person using the application. No particular user interaction model is mandated, and each implementation may present sampling through whatever interface pattern suits it.

Sampling is deprecated as of protocol version `2026-07-28`, a change made through SEP-2577. Deprecation is not the same as removal. The MCP feature lifecycle policy keeps Sampling in the specification for at least twelve months after the release of that revision, and only after that period does it become eligible to be removed. New implementations SHOULD NOT adopt it, so this description mainly serves people who maintain or migrate existing servers and clients.